**Troubleshooting: a cluttered Claude Code session or an unreliable subagent**

*Symptom: the main conversation in a long Claude Code session is losing focus.*

Delegate tasks to subagents. A subagent is an isolated assistant in Claude Code that does its work apart from the main conversation, inside its own context window, and hands back a focused summary. Only the information you need from the task is returned, which keeps the main context window clean and the conversation on track.

*Symptom: a subagent that you use is not dependable.*

Check its design against the three things that reliable Claude Code subagents are built with:

- Does it have a structured output format for what it returns?
- Does it include obstacle reporting?
- Is its tool access limited?

If one of these is missing, add it to the design.

*Symptom: you cannot tell whether a subagent is the right tool for the task.*

Subagents help more in some situations than in others, and there are common anti-patterns to avoid. Claude Academy covers both in "Introduction to subagents", a course of 4 lessons that runs 45 minutes and carries no completion badge. Besides deciding when subagents help most and spotting anti-patterns, it teaches how subagents work, how to create custom ones, and how to design them for reliability.